**Q: I'm new to this. Could someone show me a complete curl command that puts an uploaded file into a Managed Agents session on the Claude API?**

This command calls the Claude API's beta Add Session Resource endpoint:

```bash
curl https://api.anthropic.com/v1/sessions/$SESSION_ID/resources \
    -H 'Content-Type: application/json' \
    -H 'anthropic-version: 2026-10-21' \
    -H 'anthropic-beta: managed-agents-2026-04-01' \
    -H "Authorization: Bearer $ANTHROPIC_API_KEY" \
    -d '{
          "file_id": "file_011CNha8iCJcU1wXNR6q4V8w",
          "type": "file",
          "mount_path": "/uploads/receipt.pdf"
        }'
```

Before running it, set `SESSION_ID` to your session's ID and `ANTHROPIC_API_KEY` to your key, which travels as a bearer token in the `Authorization` header. Replace the `file_id` with the ID of a file you've already uploaded and keep `type` as `"file"`. The `mount_path` is optional; if you remove it, the file is mounted at `/mnt/session/uploads/<file_id>`.